`.claude-plugin/plugin.json` is the manifest of a Claude Code plugin. It is a JSON file that gives the plugin its name, and it can also add a version, a description, and other metadata. A plugin, meaning a directory of components such as skills or hooks, usually includes a manifest alongside those components.